`next_page` from the previous response is the remedy for the Claude Platform Compliance API error `The page parameter is not a valid cursor for this request.` The local session list and the local session messages endpoint return that 400 `invalid_request_error` when they cannot use the `page` value sent. Resend the `next_page` value unmodified as `page`, and direct the request to the endpoint and session that issued it. An expired cursor is a separate error, fixed by restarting without a `page` parameter.